# How to Pull Ten Days of Hourly Token Usage from `usage_report`

These steps apply to the legacy Claude Enterprise endpoint `GET /v1/organizations/analytics/usage_report`, called with an API key that has the `read:analytics` scope.

**1. Choose the start.** `starting_at` is required and inclusive. Write it as a timezone-aware RFC 3339 date-time. Nothing before 2026-01-01T00:00:00Z is allowed, and on the first page the value must fall on a UTC day at most 456 days before the current UTC day.

**2. Choose the end.** `ending_at` is optional and exclusive, so to include all of March 10 you end at midnight starting March 11. If you leave it out, the range ends at whichever comes first: now, or 31 days after `starting_at`. No range may be longer than 31 days.

**3. Set the granularity and page size.** Use `bucket_width=1h`, since the default is `1d`. The `limit` parameter is the most time buckets a page can hold. For hourly buckets it defaults to 24 and tops out at 168. (Daily buckets allow 7 by default and 31 at most; `1m` allows 60 by default and 256 at most.)

```
GET /v1/organizations/analytics/usage_report?starting_at=2026-03-01T00:00:00Z&ending_at=2026-03-11T00:00:00Z&bucket_width=1h&limit=168
```

**4. Fetch the rest.** Ten days contain 240 hourly buckets, so the first page holds 168 and 72 remain. Copy the response's `next_page` value into the `page` query parameter. The cursor is opaque, so send it exactly as received.

```
GET /v1/organizations/analytics/usage_report?starting_at=2026-03-01T00:00:00Z&ending_at=2026-03-11T00:00:00Z&bucket_width=1h&limit=168&page=<next_page value>
```

With the default `limit` of 24, the same range would take ten pages.